"A registry that lies" is how Anthropic's ai-governance-legal plugin describes a use case registry that reflects only formal deployments while unapproved AI tools are running. To avoid that, anything found during shadow AI discovery goes into the registry marked `[UNDOCUMENTED — NEEDS TRIAGE]`, where the triage skill will find it. The same part of the interview handles companies that both build and deploy AI: depth goes first to whichever side presents more governance surface area for now. Both instructions are in the plugin's cold-start-interview skill.